**Typography of the Claude button**

The Claude button's label, in Claude Platform OAuth (beta), is set at weight 500 in the system's sans-serif font, which developers may not replace. Three declarations in `.claude-button` define its face, spacing and case:

```css
font: 500 0.875rem/1.4286 ui-sans-serif, system-ui, -apple-system, "Segoe UI",
  Roboto, "Helvetica Neue", Arial, sans-serif;
letter-spacing: normal;
text-transform: none;
```

Another rule holds the text color and `text-decoration: none` steady through the `:link`, `:visited`, `:hover`, `:focus` and `:active` states.